**`javascript_exec`: input, output and conditions of use**

`javascript_exec` evaluates Claude's code in the page context and returns the last expression's value as text. Claude writes an expression, not a `return` statement. This optional member of the Claude API's browser use tool (`browser_toolset_20260801`) has the page's full privileges: cookies, storage and same-origin requests. Enable it only in sessions holding no credentials, keep the domain allowlist in force, treat what comes back as untrusted input, and log the emitted code.

```json
{
  "type": "tool_use",
  "id": "toolu_01N7gVzFEfZjLjgsYwnrPgrF",
  "name": "javascript_exec",
  "toolset_name": "browser",
  "input": { "text": "document.title", "tab_id": "tab-1" }
}
```